To check a draft against a policy, Claude has to be able to open the draft and the policy. With Claude Tag in Slack, both are read from the tool where your team stores them, which might be Confluence, Notion, or Google Drive. The channel's link to such a tool falls under the connection category called "Knowledge and docs", and document review treats that category as required.